A music licensing app shows artists' lawyers a short digest of each licensing deal, written by Claude. The developer currently checks only word count. She has no way to record two things that testers should look for: whether a short digest dropped something important, and whether digests of different deals are laid out alike.

Two suggested success criteria for legal summarization with Claude cover these questions. Conciseness means condensing the legal document to its essential points without losing important details, so brevity alone does not satisfy it. Consistency applies when multiple documents are summarized, and it means that the LLM keeps a consistent structure and approach in each summary. The developer asks testers to compare each digest with its contract for conciseness, then read several digests together to judge consistency.